**The `if` field on Claude Code hook handlers**

`if` is an optional field on a Claude Code hook handler that filters when the hook runs. Its value is written in permission rule syntax, which names a tool and a pattern for its arguments, such as `"Bash(git *)"` or `"Edit(*.ts)"`. Claude Code evaluates it on six events only: `PreToolUse`, `PostToolUse`, `PostToolUseFailure`, `PermissionRequest`, `PermissionDenied`, and `PreSkillShellCommand`. On any other event, a handler that has `if` set doesn't run at all.

```json
{
  "type": "command",
  "if": "Edit(*.ts)",
  "command": "/path/to/lint-check.sh"
}
```